The google-tag-manager skill belongs to Google Tag Manager by Markifact, a Claude plugin listed in the claude.com marketplace. It works with Google Tag Manager (GTM) through Markifact. The tasks its description names include container audits, reviewing tags, triggers and variables, building tracking changes in a workspace, and previewing. It ships alongside one other skill, getting-started, which handles onboarding.